**Letting members make mockups, posters, and decks in Claude for Government**

For members to request a mockup, poster, or web page from Claude and then revise it together, an administrator turns on the beta setting **Artifact types > Design**. For slide decks, the matching beta setting is **Artifact types > Slides**. Each starts off in Claude for Government and needs Claude Desktop 6.6395.0 or later. Switching either one back off blocks new designs or new decks respectively, and existing designs and decks are not deleted.